# Wide tables and blocked clipboards: two safeguards in Small Business plugin artifacts

The artifact style guide of Anthropic's Small Business plugin prepares its HTML pages for two practical problems. The table sets the safeguards side by side.

| | Wide table | Blocked clipboard |
|---|---|---|
| Risk | The page scrolls sideways | The sandbox blocks the Clipboard API |
| Component | Table | Copy block (`.copy-block`) |
| Safeguard | A wrapper with `overflow-x: auto` | A manual-select fallback |
| Name in code | `.table-scroll` | `fallbackSelect(btn)` |

**Width.** The `.page` container is a flex column with `max-width: 840px`, `margin: 0 auto` and `padding: 2rem 1.5rem`, and its panels are separated by `gap: 1.25rem` instead of margin. A wide table gets a wrapper of its own. Inside, rows have hairline dividers and numbers align right in `--font-mono`.

```html
<div class="table-scroll">
  <table>
    <thead><tr><th>Customer</th><th>Amount</th><th>Days overdue</th></tr></thead>
    <tbody>
      <tr><td>Corwin & Bay</td><td class="num">USD 1,240</td><td class="num">14</td></tr>
    </tbody>
  </table>
</div>
```

**Copying.** A copy block holds text that the owner will paste elsewhere, for instance a job post or an email draft. The function `copyBlock(btn)` hands the text of the following `<pre>` to `navigator.clipboard.writeText` and displays "Copied" for 1500 ms. A missing API or a failed call leads to this fallback:

```js
function fallbackSelect(btn) {
  const range = document.createRange();
  range.selectNodeContents(btn.nextElementSibling);
  const sel = window.getSelection();
  sel.removeAllRanges();
  sel.addRange(range);
  btn.textContent = 'Selected — press Cmd/Ctrl+C';
}
```

The guide attaches a warning to the copy button: test it, and do not assume that it always works.